Recent News & Developments, section 6 of the Sales/BD template in the S&P Global plugin's tear-sheet skill, is a list of 3-5 bullets of one sentence each. They run most recent first and include a date if one is available. Claude is told to lead with the latest earnings report, which the template calls the most important recent event for a sales meeting and the context for everything else. After it come M&A (mergers and acquisitions), product launches, leadership changes and major wins.